The BigID plugin for Claude lists six skills on its marketplace page, in addition to the official BigID MCP (Model Context Protocol) connector. The skills are named as follows:

- `bigid-access-graph`
- `bigid-create-assessment-template`
- `bigid-create-jira-tickets-for-policy-violations`
- `bigid-regulations-and-frameworks`
- `bigid-security-posture`
- `bigid-shadowai-and-ai-risk`

The listing describes these skills as optimized and says they help users explore, manage and act on their data.